**Twenty-two tools for Linear**

Twenty-two named tools make up one Claude marketplace plugin for project management. Five concern issues themselves, two concern issue statuses and one concerns issue labels. Projects account for four, while comments, documents, teams and users each have two. Cycles get a single tool, and so does documentation search. This breakdown describes the tool list published for the Linear connector for Claude on claude.com.